**What must be confirmed before an NCR is final**

Customer-facing work in the `root-cause-capa` skill stays blocked until a nonconformance report (NCR) shows `approved` in its `approval_state` field. Getting there takes a quality owner, who checks what was found, which requirement is cited, how wide the suspect scope is and how the parts will be contained. That review happens before the NCR becomes final, and it is the earlier of the two approval gates defined by the `ncr-writeup` skill in Claude for Manufacturing.